**Waiting for a long-running MCP operation to finish**

After a server hands back a `taskId` instead of a final result, a Model Context Protocol client using the Tasks extension checks on the work repeatedly. It spaces those checks according to the `pollIntervalMs` value supplied with the task, and it keeps going until the status is `completed`, `failed`, or `cancelled`, the three terminal states. Each check is a `tasks/get` call that carries the `taskId`.